**What order do messages go in when I re-add a system instruction that compaction swallowed? I was about to put it directly after the summary.**

Put it after the next new `user` turn instead. With on-demand compaction (beta header `compact-2026-09-04`), `role: "system"` messages in the summarized range lose their effect, both text instructions and any per-message effort level. The rebuilt `messages` look like this:

1. The `compaction` block, exactly as returned
2. Your next new `user` turn
3. A `role: "system"` message restating the instruction or effort level

Leave that system message in your history from then on, so later requests include it too. If you keep recent turns after the block, check the separate guidance on changing the system prompt or tools for where the message goes.